**Where the version goes when upgrading the sandbox**

An insurance pricing team lets Claude run calculations through the Claude API and wants to move to a newer release of that capability. A developer's draft puts the release date into the tool's name.

That is the wrong field. Both fields of the code execution tool definition are fixed: `name` must be `code_execution`, and `type` selects the version.

```json
{
  "type": "code_execution_20260120",
  "name": "code_execution"
}
```

The current versions are `code_execution_20250825`, `code_execution_20260120`, and `code_execution_20260521`, and every supported model accepts all three. The first supports Bash commands and file operations, and `code_execution_20260120` adds REPL state persistence and programmatic tool calling from within the sandbox. Claude Haiku 4.5 is an exception: those two capabilities aren't available there, so the newer versions behave like `code_execution_20250825`.